It's a new hire's second week, and she has inherited a billing module that nobody has documented. She has been jumping from file to file, sketching call chains on paper, and still can't tell where execution begins.

Claude Code, Anthropic's coding agent, reads the actual codebase and can explain it. The Claude Code communications kit suggests this prompt for understanding code: "walk me through how [module] works, then tell me where the entry point is." For her task it becomes:

```
walk me through how billing works, then tell me where the entry point is
```

The request has two parts, a tour of the module and then a pointer to its starting place. File reads inside the working directory don't trigger permission prompts, so Claude Code can read the module without interrupting her.